Up to 16 key-value pairs can be kept on a memory store for your own purposes, for instance to note which end user it belongs to. Each key runs from 1 to 64 characters, and each value is limited to 512. Lists cannot be filtered on these pairs. In the Anthropic Terraform provider, the `anthropic_beta_memory_stores` data source returns them per item as `metadata`, a Map of String.

```hcl
data "anthropic_beta_memory_stores" "stores" {}

output "first_metadata" {
  value = data.anthropic_beta_memory_stores.stores.items[0].metadata
}
```